**Our warehouse is hooked up to Claude, but a teammate of mine only has spreadsheets she uploads. Does `/build-dashboard` treat our data differently?**

It collects the data differently but stores it the same way. The `/build-dashboard` skill, part of the Data Analyst plugin in Anthropic's anthropics/knowledge-work-plugins repository, tells Claude what to do in each case. If a data warehouse is connected, Claude queries the necessary data and embeds the results as JSON within the HTML file. If the data is pasted or uploaded, as with your teammate's files, Claude first parses and cleans it and then embeds it as JSON in the dashboard. Both of you end up with an HTML file that carries its data inside it.